**The Claude Approvals check says "Cannot evaluate: classifier outside advisory" on PRs in a directory with its own policy file. What causes that?**

Some custom classifiers in Claude Approvals may be placed only under a rule's `advisory` key, the list of classifiers that run without the rule depending on their answers. A classifier falls in this group when either is true:

- Its `tools` list `reviewers` or `labels`.
- It has an input with no `merge`.

If a rule reads the result of such a classifier, the check on pull requests under a directory's policy file can show **Cannot evaluate: classifier outside advisory**. Remove the classifier from whichever rule reads its result, and list it under `advisory` in an enforced rule that has no `if`.